**Is there a standard checklist of latency fixes I should apply to any Claude API project, top to bottom?**

No. Start by finding where the wait is, because each workload shape points to different levers. A long prompt read again on every call points to prompt caching. Many model calls in one loop point to agent-loop changes, slow tools to concurrent execution, long output to shorter output, and heavy thinking to lower effort. Slow outliers call for a diagnosis first. Each lever also has cases where it gains nothing or needs care, so most won't earn a place on a given workload. One case leaves latency work altogether: when nobody is waiting on the result, use cost optimization (`cost-optimize`) and Batch Processing instead.